The Microsoft 365 plugin for Claude accepts different account types depending on the Claude plan. On Free, Pro, Max, and Ultra, a user may connect either a work or school account, written in the form you@yourcompany.com, or a personal account from outlook.com, hotmail.com, or live.com. Team and Enterprise plans support work or school accounts only.